**Q: My handler for Agent tool results hit a status it didn't recognize, `queued_to_running`. What triggers that in the Claude Agent SDK for TypeScript?**

It appears when a resume call points at an agent that has not finished. Version 0.2.75 of the Claude Agent SDK for TypeScript added the `queued_to_running` status to `AgentToolOutput`, the output type of the Agent tool. The status is returned when `Agent({resume})` targets an agent that is still running. A handler written against a release older than 0.2.75 would not have a case for this value, so add one, and treat it as a sign that the targeted agent was still running at the time of the call.